Before calling Claude on the `bedrock-runtime` endpoint of Amazon Bedrock, a developer confirms that AWS credentials are working. The earlier steps are an AWS account with programmatic access, an AWS CLI install no older than `2.13.23`, and the credentials themselves. Those come from running the AWS configure command or from following the directions at **Command line or programmatic access** in the AWS dashboard. The check itself is the AWS CLI command `aws sts get-caller-identity`.